**Porting a Claude Tag credential checker from Python to Go and Java. What's `read_only` called there?**

In Go it's `ReadOnly`, and in Java it's `readOnly`. The Claude Tag API is in beta and open to Claude Enterprise organizations only, and its SDKs spell this Bundle credential field as follows:

| Where | Name |
| --- | --- |
| API field name | `read_only` |
| Java, PHP | `readOnly` |
| C#, Go | `ReadOnly` |

Only the spelling differs. In every language it's a Boolean that appears on credentials in responses, and `true` means the API can read the credential but answers an update or delete with `400` and `credential_read_only`. People change or delete those credentials in claude.ai.